**Our data lives in spreadsheets, some XML, and a few screenshots. Must I convert everything to CSV before Claude's code execution tool can handle it?**

No conversion to CSV is needed for those kinds of files. The Python environment of the Claude API code execution tool can process a variety of files uploaded through the Files API, including:

- CSV
- Excel, both .xlsx and .xls
- JSON
- XML
- Images in JPEG, PNG, GIF, or WebP format
- Text files such as .txt, .md, and .py, among others

Excel spreadsheets and XML are covered directly, and screenshots are covered when saved in one of the listed image formats. Upload each file, then reference it in your message with a `container_upload` content block.